**`scan.scan_id` in a plugin security scan override activity**

The `scan_id` inside the `scan` object of a `claude_plugin_security_scan_override_updated` activity identifies the security scan that the snapshot describes. The activity comes from Anthropic's Compliance API feed, `GET /v1/compliance/activities`, and records an administrator allowing a plugin version despite its scan verdict, or that allowance being revoked. The event also has a top-level `scan_id`, which names the scan whose verdict the decision applies to. The two values differ when a newer completed scan had replaced the allowed one, or when the allowed scan was no longer on record. The `scan` object is optional and can be null.